**Got real token counts for a single tool call?**

*Budgeting for a feature on the Claude Messages API. I'd like concrete `usage` numbers for both legs of a tool loop.*

Anthropic's `get_weather` example with `claude-opus-5-6` reports these values in `usage`, the response field that counts tokens:

| Request | `input_tokens` | `output_tokens` |
|---|---|---|
| First (returns the tool call) | 610 | 74 |
| Second (returns the answer) | 720 | 41 |

Billed input rises from one request to the next because the second request pays for four things: the tool definition, the question, the call and the result. The numbers belong to that one short exchange about packing for Lands End, so read `usage` on your own responses to get figures for your tools and prompts.